**Worked example: three requests to Claude with the local Microsoft 365 connector**

A user runs Claude Desktop with the local Microsoft 365 connector on its standard read scopes. Claude can read the user's profile, mail and events in their own and shared mailboxes and calendars, their online meetings, and the OneDrive files, SharePoint content, and Teams chat messages they can access. It can also find meeting times.

**Request 1: "Search my Teams chats for 'launch date'."** The search returns an error with an admin consent link. Searching Teams messages depends on the optional scope `ChannelMessage.Read.All`, even for 1:1 and group chats. That scope, which also lists a channel's messages, requires tenant-admin consent. In the meantime `Chat.Read` offers another route: `teams_list_chats` lists the chats and `read_resource` reads their messages.

**Request 2: "Which department is Priya in?"** This calls for the optional scope `People.Read`. Its people search returns phone numbers, department, office, and company, and resolves a name to a user before a Teams chat begins.

**Request 3: "Who manages Priya?"** The manager appears in those results once `User.Read.All` is added. It needs tenant-admin consent and Claude Desktop 19.9903.0 or later, and it has no effect unless `People.Read` is present.

**The fix.** All three scopes belong in the connector's **Access** field (`scope` in the `managedMcpServers` entry), along with the standard scopes to keep. Admin consent for `ChannelMessage.Read.All` and `User.Read.All` comes before they are listed. A form whose **Access** differs from the defaults shows **Approve in Microsoft Entra**, which lets an Entra administrator consent to the whole list at once, and **Copy link** copies it for sending. The link is in the admin console, and in the in-app configuration window from Claude Desktop 20.10192.0.